While writing a script that collects revision details for an agent's components, Mei, a release engineer, assumed every revision would be numeric. Before declaring her variable types she checked whether that holds for skills too.

It does not. In the `anthropic_beta_agent` data source of the Anthropic Terraform provider (public beta), which reads a Claude Managed Agents agent, `skills.anthropic` and `skills.custom` expose the same two read-only attributes, `skill_id` and `version`, and both are Strings. The `version` of a predefined agent, meaning a saved agent that a workflow run's plan can use, is a Number.

```
skills.anthropic.skill_id   (String)
skills.anthropic.version    (String)
skills.custom.skill_id      (String)
skills.custom.version       (String)
multiagent.multiagent_20261001.workflows.enabled.predefined_agents.version  (Number)
```

Mei types skill versions as strings and predefined agent versions as numbers. The identical shape of the two skill variants lets her handle them with the same logic.